**Why run a joint confirm when each choice already passed?**

*I validated the Claude model, then the prompt, then a lower effort setting, each against my eval. Another combined run feels redundant. What does it buy me?*

It is insurance against an interaction that has not been measured. In an eval-driven cost search, the winning prompt was selected at an earlier effort point, which may differ from the effort you finally ship. The direct interaction between prompt and effort is unmeasured, so a prompt tuned under rich thinking may not hold at lower effort. The joint confirm covers that gap by testing the full (model, prompt, effort) configuration together: re-sample effort around the chosen point at n>=3, with pass criteria registered beforehand, and report that run's result.